The timing rules for end-customer zero data retention (ZDR) govern both the offer and the announcement. A company completes setup before offering one of its customers ZDR on the covered Claude models. If Anthropic gave a later date for a specific model, setup for that model is due by that date instead, though the terms might need accepting earlier. Customers shouldn't hear that ZDR applies until access is on and the company has recorded their eligibility, marked them, and moved their traffic.